**Q: Our laptops already have Claude Code managed settings deployed. How do I get them to obey the Enterprise Admin Console, and do I have to delete what's there?**

Deleting is one of two options for a Claude Desktop third-party (3P) organization. Managed settings here means a `managed-settings.json` file, an MDM profile on macOS, or a Windows registry policy outside `HKCU`.

The first option is removal. Move the settings into the console first, then remove all of them from the computer. Afterward you deploy no Claude Code settings to that machine.

The second option is to keep the managed settings and name your organization in them. Choose this when you need a setting that the console can't set, or when you want to require developers to sign in.